Claude API examples written for the official Rust SDK may not match the crate in your project, so look at which version was installed. A 0.0.x number means the project holds a community crate whose interface differs from Anthropic's beta SDK. `cargo add anthropic` picks such a version when the project's `rust-version` or the installed toolchain is out of date; the official SDK needs Rust 1.94.1 or later. Run `cargo remove anthropic`, bring the old piece up to date, and repeat `cargo add anthropic` to get `anthropic` 0.1.0 or later.